**Working out a plugin tool's callable name in Claude Code**

Three pieces identify a tool that comes from a plugin's bundled Model Context Protocol (MCP) server: the plugin, the server key and the tool. Take `my-plugin`, `database-tools` and `query`. Claude Code joins them into this name:

```
mcp__plugin_my-plugin_database-tools__query
```

Hyphens survive because `-` is allowed, along with `_`, `0-9`, `a-z` and `A-Z`; every other character is swapped for an underscore. The general pattern behind the example is `mcp__plugin_<plugin-name>_<server-name>__<tool-name>`.